A commercial director trimming her team's quoting routine asks whether the follow-up at the end, handling late replies and flagging silent customers, could be skipped to save effort.

The customer-inquiry-intake skill in the Claude for Manufacturing plugin (anthropics/claude-plugins-official) says of that follow-up, its step 7: "This step is not optional." Step 7 folds customer answers back into the existing inquiry and surfaces an inquiry as stale when a configurable interval passes with no reply.

The skill gives its reason directly. It states that silently aging out is the single most common way an RFQ, a customer's request for a price and delivery date, joins the unbid book, and that the unbid book is the number the skill exists to reduce. Removing the step would leave unanswered inquiries to go quiet without the estimator being prompted to quote them with exclusions or drop them deliberately.